Three questions about an agent's history can be answered from the agent list in the public beta Anthropic Terraform provider. When did its first version, version 1, come into being? That time, identical across all versions, is `created_at`. When was the version on display written? That is `updated_at`. When was the agent archived? That is `archived_at`, which stays null for an agent that is not archived. All three are attributes of `items` in the `anthropic_beta_bedrock_agents` data source.

```
created_at (String)
updated_at (String)
archived_at (String)
```